The **LSP plugin recommendation** dialog appears at most once in a Claude Code session. It offers to install a code intelligence plugin, which connects Claude Code to a language server, and it is shown for the first matching file that Claude edits. A file matches when a marketplace you added, or the official one Claude Code registered, lists such a plugin for the file's extension and the plugin's binary is installed.